**The error says "only an API key created in that organization can delete this kind of project". Which scope did I forget to tick? This is the Claude Compliance API.**

Scopes are not the cause here. The full 403 message on a project delete reads:

```text
The project's organization has compliance settings under which only an API key created in that organization can delete this kind of project. Nothing was deleted.
```

An organization's compliance settings blocked the call, which can happen for projects in the new projects experience. Adding scopes to another key does not address that. Avoid keying your code to this sentence as well, because the file delete phrases the same refusal in other words. Read `error.details.error_code`, which holds `organization_requires_own_api_key` or `organization_compliance_restricted`, and branch on that value.